**We run on a Microsoft Foundry deployment hosted on Azure. I set `ENABLE_TOOL_SEARCH=true`, yet all the tool definitions still load at the start. What am I configuring wrong?**

Nothing is misconfigured. Tool search, the Claude Agent SDK feature that loads tool definitions on demand, isn't supported on Microsoft Foundry deployments hosted on Azure. Those deployments reject it server-side. The SDK detects that rejection and loads the tool definitions upfront for that deployment instead, which is what you are seeing. Changing `ENABLE_TOOL_SEARCH` can't override this outcome, because the refusal comes from the deployment itself.